**We're spinning up `login.example.com` and `app.example.com`. I remember waiting on DNS when we verified `example.com` for our Claude sign-in app. Must we repeat that per subdomain, or renew it at some point?**

Neither. For Sign in with Claude OAuth apps, a proven domain is one whose control you showed by adding the DNS TXT record that the Claude Console gives you. The proof covers the domain itself and its subdomains, so `example.com` already includes `login.example.com` and `app.example.com`. Once proven, a domain stays proven.

Coverage doesn't mean that every move is free: changing a live app's homepage hostname, even to a covered subdomain, limits sign-in to test users until Anthropic approves it. The feature is in beta and can change.